Thousands of saved conversations sit in a folder for a customer-support bot, and the developer worries that a careless command will resend all of them to the Claude API. He wants to test a few first, to learn whether the bot's history edits invalidate earlier reasoning on Claude Haiku 5.5. That model has preserved thinking, which checks each replayed `thinking` block against the system prompt, tools and messages that preceded it.

The replay script `drop_block_probe.py` guards against accidental sending. Without `--yes` it sends nothing: a bare invocation prints the plan and stops.

```text
python3 shared/preserved-thinking-migration/drop_block_probe.py captures/
```

Once he adds `--yes`, two flags limit a first run. `--max-requests` caps the requests and `--max-conversations` caps the conversations. These caps matter because each request replayed against `/v1/messages` is billed.